**Can I pull files from a GitHub repo into a Cowork project?**

*I keep a Cowork project for our release planning, and I'd love Claude to see a few files from our repo. Is there a built-in way?*

Yes, provided your organization deploys Claude Desktop with its own model provider and has set up the GitHub connector. Go to the project's page, add files, and choose **GitHub**. Then pick a repository, a branch, and the files you want. Claude Desktop copies the text files among your selection to your computer.

One exception matters: if your organization has turned on the project coordinator, projects have no **GitHub** option and no **Sync now** button (the control that fetches newer versions of the copies). In that setup this route isn't available.